**How do I see what's attached to one of my Managed Agents sessions?**

*I have a session running and want to know which files or repos it has. Is there an API call for that?*

Yes. The Claude API has a beta endpoint named List Session Resources, which returns the resources belonging to a Managed Agents session. Send a GET request to this path:

```
GET /v1/sessions/{session_id}/resources
```

Replace `{session_id}` with the ID of the session you want to inspect. The results come back in a `data` array, and the documented sample response includes both a file and a GitHub repository. The endpoint is in beta, and Anthropic's example call sends the header `anthropic-beta: managed-agents-2026-04-01`.